# Questions about `updated_permissions` in the Python Agent SDK

**What does an allow result carry?**
A permission callback in the Python Agent SDK (`claude-agent-sdk`) lets a tool call proceed by returning this dataclass:

```python
@dataclass
class PermissionResultAllow:
    behavior: Literal["allow"] = "allow"
    updated_input: dict[str, Any] | None = None
    updated_permissions: list[PermissionUpdate] | None = None
```

Set `updated_input` to run the tool with modified input instead of the original. Set `updated_permissions` to apply permission updates along with the approval.

**Do I have to build the updates myself?**
Not always. The `ToolPermissionContext` argument has a `suggestions` list of `PermissionUpdate` objects proposed by the CLI, and you can return them.

**Why is a Bash rule still active in a later session?**
A Bash prompt may include a suggestion with the `localSettings` destination. When your callback returns it, the rule is written to `.claude/settings.local.json` and persists across sessions.

**I returned an allow result and the call was denied. Why?**
Check whether the denial message ends with `updatedPermissions may hold at most 4096 updates, rules and directories in all.` Claude Code treats a result with more than 4,096 items as invalid and denies the call.

**How are items counted?**
Count one for each `PermissionUpdate`, plus one for every entry in its `rules` or `directories` list. A single update with 4,096 rules therefore totals 4,097 items and is over the limit, whereas one with 4,095 rules totals exactly 4,096 and fits.